A 300-line module and a large codebase call for different numbers of parallel agents. For the focused module review, about ten subtasks is usually the most needed; for a broad audit of the codebase, a higher count can be justified. In both cases the dividing lines follow concerns, components or questions, one per subtask, instead of lines or file sections. Anthropic's Python orchestration mode example for the Claude API gives `claude-opus-5-6` this advice under the label "Granularity" in the description of its `Workflow` tool.